A language-tutoring company likes to try new Claude models soon after they appear, but it upgrades its self-hosted Claude Managed Agents server only occasionally. The server sends model calls to Amazon Bedrock, and the developer wants lesson agents to be able to name a model released after the server version.

The server reads Amazon Bedrock's model lists for this purpose: they let agents use a model that is newer than the server's release. To read them, the AWS identity that the server signs with needs two permissions on resource `*`:

* `bedrock:ListFoundationModels`
* `bedrock:ListInferenceProfiles`

The tutoring team grants both. A team that would rather not grant them can skip the list reading by setting `inference.list_models` to `false` in the settings file:

```yaml
inference:
  provider: bedrock
  region: us-east-1
  list_models: false
```

The invoke permissions, `bedrock:InvokeModel` and `bedrock:InvokeModelWithResponseStream`, are needed either way.